A logistics team writing a shipment-tracking assistant in Java likes simple value holders with one constructor listing every field. A new hire asks why requests to Claude aren't built that way, since the rest of the codebase is.

The Anthropic Java SDK deliberately does not use data classes. Adding a new field to a data class is not backwards compatible, and the SDK avoids introducing a breaking change each time one of its classes gains a field. Requests are created with the builder pattern, where values are set by named methods:

```java
import com.anthropic.models.messages.MessageCreateParams;
import com.anthropic.models.messages.Model;

MessageCreateParams params = MessageCreateParams.builder()
    .model(Model.CLAUDE_OPUS_5_6)
    .maxTokens(1024L)
    .addUserMessage("Draft a note about a delayed parcel")
    .build();
```

The team's tracking code starts from `MessageCreateParams.builder()`, sets the model, token limit and user message, and finishes with `build()`.